**Restoring access after Agent Platform denies Claude Code**

To get Claude Code working again after Google Cloud's Agent Platform denies authorization, start with how you connect. Anyone who has `CLAUDE_CODE_USE_ANTHROPIC_GOOGLE_CLOUD` set should use the separate procedure for Claude Models on Google Cloud (Anthropic managed). Where the message says this environment manages the credentials, only a retry or an administrator can help. Everyone else verifies that the signed-in identity holds the required IAM roles and that the project has access to the model. These steps address the 403 error that Claude Code titles `Google Cloud authentication failed`.